**`unwrap()` rejects old payloads. Doesn't that mean retried webhook deliveries could get thrown out as stale?**

No. The SDK helper `unwrap()` does report an error when a Claude Managed Agents webhook payload (beta) is more than 5 minutes old, but the `webhook-timestamp` header is stamped when a delivery attempt is signed and is regenerated on every retry. Retries therefore aren't rejected by that freshness check.

As a consequence, `webhook-timestamp` is the clock for the delivery attempt and not for the event. To learn when the event occurred, read `created_at` from the payload. The field is named `createdAt` in the Java and PHP SDKs and `CreatedAt` in C# and Go.